**Keyboard person here. Can I open the Claude Code chat in VS Code from the Command Palette, without hunting for icons?**

Yes. Bring up the VS Code Command Palette with `Cmd+Shift+P` on Mac, or with `Ctrl+Shift+P` on Windows and Linux. Then run the command named **Claude Code: Open in New Tab**. That opens the chat panel of the Claude Code extension, which is where you read your conversation with Claude and type prompts. The Command Palette is an alternative to clicking the Claude icon in the editor or the **Claude Code** entry in the Status Bar.